**Receiving Zoom meeting events in real time**

To hear about a Zoom meeting's lifecycle events in real time, such as `meeting.started` or `meeting.ended`, an integration should set up webhooks. That advice comes from the meeting-lifecycle example in the rest-api skill of the partner-built Zoom plugin for Claude. A developer looking for the full implementation is sent from there to a companion document, the Webhook Server Example, stored as `webhook-server.md`.